**Q: Is there an endpoint that tells me what each Claude model can do? I'd like my service to look it up at startup.**

Yes. Call the List Models endpoint (`models/list`) of Claude's Models API, which lets code query token limits and supported features. Every available model in the response comes with four useful pieces:

- `max_input_tokens` and `max_tokens`, which give the model's token limits
- `line`, the name of the model line it belongs to, or `null` if it belongs to none
- `capabilities`, an object that reports feature support, such as thinking settings, server tools and async tools

Your service can read these values when it starts and use them to decide which options to offer per model. The API reference has the endpoint's parameters and complete response.